**A colleague says that both mid-conversation tool betas for Claude cover the same clouds. I have my doubts. Who's right?**

You are. By-reference tool changes, under the beta `mid-conversation-tool-changes-2026-07-01`, are documented for six platforms: the Claude API, Claude Platform on AWS, Claude Models on Google Cloud (Anthropic managed), Microsoft Foundry, Claude in Amazon Bedrock (`bedrock-mantle`) and Google Cloud Vertex AI.

Inline tool definitions, which define a tool inside a message under the beta `inline-tools-2026-09-15`, are documented for only the first four. The gap is two platforms: Amazon Bedrock (`bedrock-mantle`) and Vertex AI have the by-reference beta documented but not the inline one. If a single harness must run on all six, the by-reference beta is the one whose documented coverage matches.